Copying from the wrong clipboard entry, an engineer at a car-rental company saved some other credential where the installer's one-time token belonged. The correct value is in place now, and the engineer assumes that overwriting settled the matter.

With a Claude Enterprise MCP tunnel, an API key or token stored by mistake as the setup token stays valid. What to do depends on what it was:

* **A connect token that an install uses:** replace the connect token instead of revoking it.
* **Anything else:** revoking cuts off its other uses, so check for those first, then have it revoked.
* **A setup token belonging to another tunnel:** it's listed on that tunnel's page.

On Helm, record which credential the old `tunnel-setup` Secret holds before deleting that Secret. These steps cover a research preview tunnel only on release 3.0.0 or later.